**Troubleshooting: Claude's response is too brief or only partially complete**

**Symptom.** You sent Claude a prompt (the message that tells Claude what you want), and the response (Claude's reply) fell short in one of two ways. Either it was too brief for your purpose, or it completed only part of what you asked for.

**What to look at.** Turn to your own wording. For responses that are too brief or only partially complete, the Claude Help Center suggests that you consider retooling your prompts, meaning that you rework what you send to Claude.

**How to continue from the short answer.** If the existing response is a useful start and you want Claude to pick up where it left off, Anthropic recommends giving Claude both halves of the earlier exchange when you write your next prompt:

1. The previous prompt, which is the request that you originally made.
2. The previous response, which is the brief or unfinished text that Claude returned.

With those two pieces in the new prompt, add your request for Claude to carry on from the point where the response ended.

**Check before sending.** Read through the new prompt and confirm that it contains both your earlier request and Claude's earlier reply. The recommendation is to supply the two together, so a follow-up holding just one of them does not match it.